The Controller of a Claude for Work account (Team or Enterprise plan) is the commercial customer that created it, and the role brings authority over both membership and data use. The customer controls who can be a member of its team. It also provides Anthropic with instructions for how the data submitted by its Users can be used. Anthropic, acting as Processor, handles the data only as those instructions direct, in order to provide the Claude service.